**Q: All my tools return the right thing when I give them good input in the MCP Inspector. What else should I throw at the server before I call it tested?**

Good input covers only the successful path, so test the edges next. For a Model Context Protocol server, edge-case testing with the MCP Inspector should cover:

- **Invalid inputs:** values that your tools should not accept.
- **Missing required prompt arguments:** request a prompt and leave out an argument that it requires.
- **Concurrent calls:** more than one call in progress at the same time.

An HTTP server has one more item, which is testing under both protocol eras, `legacy` and `modern`. In every case, check that the error the server returns is one you intended. This is the third step of the Inspector's recommended loop, after the CLI check and web exploration.